**New to this. I want to fork our thread into #design, but nobody has added Claude to that channel. What do I do first?**

Invite Claude to #design before you fork. The `!fork` command in Claude Tag (Claude in Slack) continues a thread's conversation in a new thread, and it needs both you and Claude to be members of the destination, which must be a public channel. In #design, send:

```text
/invite @Claude
```

Then return to the original thread, choose #design from Slack's `#` autocomplete so it arrives as a channel mention, and add your prompt:

```text
@Claude !fork #design suggest layouts for this request
```

The original thread has to be one Claude is part of, in a public channel.